An agency builds a writing assistant for a publisher. To reproduce a bug, a developer exports saved Claude Fable 5.2 conversations from the publisher's production account and replays them through the agency's own, unrelated account. The model's earlier reasoning no longer carries into the replayed turns.

That reasoning travels in `thinking` blocks, and the account that produced them matters. The Claude API drops Claude Fable 5.2 thinking blocks that another account produced, so this replay isn't a faithful continuation of the original conversation.

Replay each stored conversation through the account that produced it, or through an account linked to it. If the archive mixes conversations from several accounts, the rule applies to each conversation separately. The same rule holds for Claude Mythos 5.2 thinking blocks.